**Comparison: Parcha before and after the Claude Agent SDK**

Parcha sells AI-based customer due diligence to banks and fintechs. The table sets out what changed when it made the Claude Agent SDK a key component of its agentic engine, as told by Parcha's team and Anthropic's customer case study.

| Area | Before the Agent SDK | With the Agent SDK |
|---|---|---|
| Engineering effort | A significant part of the team's energy went to edge cases and rigid workflows. | Engineers build tools and large language model (LLM) applications that solve real problems while strengthening regulatory programs. |
| Differing transaction monitoring criteria | Each variation required custom code. | The system adapts through configuration, not reconstruction. |
| Deployment of compliance processes | Processes required months of custom development. | Processes deploy rapidly with institution-specific configurations. |
| Range of customers | The difficulty of capturing each institution's unique workflows limited the types of customers served. | Parcha can serve more types of customers in a more self-serve way. |

The older workflows did function. In the team's words, "while they solved the problem for most of our current customers," they "were very hard to generalize to a broader set of use cases."

Transaction monitoring shows why generalizing was hard. One institution flags transactions over $10,000 to certain countries, and another watches velocity patterns or merchant categories.

CTO Miguel Rios Berrios said the product can now adjust to each customer's needs on the fly, with no complex workflow editor. The case study names faster onboarding, stronger security and innovation without regulatory friction as the gains for Parcha's clients.